**One agent awaits approval while another is out of funds**

A deployment assistant splits work between two agents. One is waiting for a human to approve a tool call, and the other has halted at the spending cap. The developer wonders which state will be reported, and whether approving is safe with the money used up.

In Claude Managed Agents, when one thread waits on a tool ask and another thread is paused at the budget cap, the session-level `stop_reason` is `requires_action`, not `budget_reached`. A tool ask is a call waiting on the client, such as an approval or a custom tool's result.

The client responds as usual, because settling the ask doesn't trigger a model request. For an approval it sends `user.tool_confirmation`; for a custom tool it sends `user.custom_tool_result`. Both are settle events, which a session accepts even at its cap.